A minimal prompt that asks Claude for SQL can begin with "You are an AI assistant that converts natural language queries into SQL." and finish with "Provide only the SQL query in your response, enclosed within <sql> tags." Between those two lines, the database's tables and columns go inside `<schema>` tags and the user's plain-language question goes inside `<query>` tags. In the Claude Cookbook's Text to SQL guide from September 23, 2024, the Python function that assembles this text from a schema string and a question is `generate_prompt(schema, query)`:

```python
user_query = "What are the names of all employees in the Engineering department?"
prompt = generate_prompt(schema, user_query)
```